Twenty-four tools appear on the Claude marketplace page for one forecasting listing. Nine of them concern forecasts, six concern forecasting question drafts, four concern scenarios, and the remaining five concern dashboards and search. The listing that names these 24 tools is Mantic, which can be added to Claude and says that it helps users find forecasting questions and inspect probabilistic forecasts.